A team behind a travel-planning agent on Claude Fable 5.2 logs a line whenever the start of a request differs from the previous request. The log mixes deliberate history summaries with accidental changes, and the on-call engineer can't tell which lines are bugs.

Fable 5.2 has preserved thinking: the Claude API checks each replayed `thinking` block against the conversation prefix, meaning the system prompt, tools and messages that came before it. Under that check, compaction (replacing a long history with a summary) is the one sanctioned boundary where the prefix legitimately changes.

The team therefore names compaction as such in its logs, with a distinct entry each time it happens. A prefix change that lines up with a compaction entry is expected, and any other change is one to investigate.